`enable_editor_tool` is a configuration field in the computer-use-best-practices demo, Anthropic's macOS reference implementation for computer and browser use in anthropics/claude-quickstarts. Its default is `true`. When on, it gives the model an `editor` tool with four operations: view, create, str_replace and insert. The tool is confined to the per-run scratch directory, and the demo's bash and python tools share that same workspace. The field has a second effect: it adds the TODO.md guidance to the system prompt.